**Do local Cowork sessions get the Claude Code policy from our admin console? I mostly care about limiting which plugin marketplaces people can add.**

When a Cowork session runs on the user's own machine, Claude Code doesn't retrieve server-managed settings from the claude.ai admin console, so that fetch isn't what enforces your policy there.

Your marketplace lists are a separate matter. claude.ai enforces your Team or Enterprise organization's `strictKnownMarketplaces` and `blockedMarketplaces` lists on its own whenever a Cowork user adds a marketplace from a git repository on claude.ai, or from the **Customize** or **Plugins** page in Cowork. Those two lists therefore still apply at the moment of adding, without the local session fetching any settings.